To find out why an answer failed in an eval, you want the grader's reasoning beside its ruling. Claude Academy's example for Meridian, a fictional engineering consultancy, gets both from its LLM judge, a second model that checks extracted answers, through a two-field JSON schema that the response has to match. One field carries the ruling and accepts only three values: `correct`, `incorrect`, and `unknown`. That field is `verdict`. The brief account of the reason behind the ruling comes back in the other field, `explanation`.